# Forum answer: "My usage report shows nothing for Claude's tool search"

**Question.** We turned on the tool search tool in our Messages API requests. Responses show searches running, yet `usage.server_tool_use` never mentions them. Is our accounting missing something?

**Answer.** Your report is complete. Anthropic does run tool search on the server side, searching the request's tool definitions in memory for each call and keeping nothing after the response. It is not metered as a separate server tool, however, so `usage.server_tool_use` has no tool search field to read. Look at input tokens instead: any definition that a search pulls into context is counted there, exactly as an ordinary tool definition would be.

That makes the size of your definitions the useful measurement. Above 10k tokens, tool search is recommended. Below 100 tokens in total, standard tool calling, which loads all definitions up front, fits better. Standard calling also wins when every request uses every tool.

If you are adding prompt caching as well, watch where `cache_control` goes. A definition that has both `cache_control` and `defer_loading: true` (the flag that holds a tool back until a search finds it) gets the request rejected with a 400. Choose a non-deferred tool for the breakpoint.

**Follow-up.** Since nothing is stored, what are the data handling statuses?

**Answer.** Tool search qualifies for zero data retention, subject to restrictions on Covered Models. It is not HIPAA eligible.